Sprinto's plugin in the Claude marketplace lists tools that deal with controls, frameworks and audits. They include:

```
action__ADD_CONTROL_FRAMEWORK_MAP
action__ADD_CONTROL_TO_AUDIT
action__ADD_FRAMEWORK_PRINCIPLE
```

All three are ADD actions. Their names refer to a control-framework map, a control added to an audit, and a framework principle. The plugin's description names audits and controls among the things it helps authorized organization users manage.